Compliance API local session transcripts come from sessions that run on users' machines. In a Claude Enterprise organization with a customer-managed encryption key (CMEK), these transcripts are encrypted with that key. If the key can't be used, the messages endpoint returns 503 Service Unavailable instead of transcript content. Session metadata is still listed in that situation.